`threads-account-audit` is one of six skills in Threads Insights - Automations.app, a plugin that Automations.app offers in the Claude marketplace. The skill reviews the organic analytics of a Threads account, and the account has to be an authorized one. It applies when a team asks what is working or why overall performance changed.